Cyera's Snowflake semantic layer is a set of 40 documented tables, organized by department, that the cybersecurity company's data engineering team built to make its newly governed data usable. The team paired the layer with a built-in skill covering company-specific definitions and conventions. According to Anthropic's case study, Cyera opened self-service data analytics to the whole company through Claude over this governed layer.